A freelance bookkeeper named Ines has started helping a client who tracks work in Zoho Projects. She keeps seeing the word "portal" in the client's instructions and wants Claude to show her which ones exist and what one of them looks like before she touches any tasks.

Two tools in the Zoho Projects plugin for Claude deal with portals. The first, `getAllPortals`, is the one whose name matches her request for the whole list. The second, `getPortalDetails`, fits her follow-up question about a particular portal. Both are MCP tools, meaning named operations through which Claude controls Zoho Projects data.

These two are the plugin's complete set of portal tools, and both names begin with "get". Among the plugin's 24 tools there is none named for creating or updating a portal, so Ines should not look for one there.